No log output after exporting a logging variable in a Go, Ruby, C# or PHP project is expected, because those four Claude SDKs don't read it. In Python, TypeScript and Java, an environment variable does switch on the SDK's logging, with detail about requests and responses to the Claude API. That variable is `ANTHROPIC_LOG`, set to `info`, or to `debug` when more verbose output is wanted.

```bash
export ANTHROPIC_LOG=debug
```